Writing the configuration that lets a Claude Managed Agents agent start phased background runs of many agents (dynamic workflows) means filling in two `type` values. The inner one, on `workflows`, is `"enabled"`. The outer one belongs to the `multiagent` object itself and consists of the word `multiagent`, an underscore and eight digits:

```
multiagent: {type: "multiagent_20261001", workflows: {type: "enabled"}}
```

The exact string to use is `multiagent_20261001`.